Services with a health status, alerts that have fired, and runbooks made of steps are kept in three separate JSON files in the freeform breakout of Anthropic's Agent SDK workshop. Service records go in `services.json`, alert records in `alerts.json`, and runbook records in `runbooks.json`. All three belong in the freeform data directory, and the tool category that expects this set of files is `ops`.